**Q: Is the Render connector in the Claude marketplace something a third party built, or does it come from Render itself?**

It comes from Render. The Render connector listed in the Claude marketplace is Render's official MCP server. Through it, AI apps and agents can create, deploy and manage Render cloud infrastructure using natural language, so you describe what you want in ordinary words and the app calls the server's tools. You add it with the "Add to Claude" option on the marketplace listing.